**How to save and clear a per-model effort level in Claude Code**

Claude Code can remember a separate effort level for each model you use. It stores these levels in the `modelSettings` key.

1. **Save a level.** In an interactive session on your machine, save the level as your default with `/effort` or with the effort slider in the `/model` picker. Picking a level in the VS Code extension's model picker saves it too. Claude Code writes `low`, `medium`, `high`, or `xhigh` under the model you are using at that moment.

2. **Check the entry.** After you save `high` while running Opus 5.5, the setting looks like this:

   ```json
   {
     "modelSettings": {
       "claude-opus-5-5": {
         "effortLevel": "high"
       }
     }
   }
   ```

   Opus 5.5 now stays at `high`, and other models go on using their own saved or default levels. You can also write this block by hand.

3. **Switch IDs freely.** The entry sits under the model's canonical name, here `claude-opus-5-5`. Claude Code matches the model's alias, its date-suffixed ID, its `[1m]` form, and recognized provider-specific IDs to that same entry, so one entry serves them all.

4. **Clear the level.** Run `/effort auto`. The command removes the saved level for the current model only. Entries for other models remain, and so does any top-level `effortLevel` key.

5. **Adjust a model you aren't running.** `/effort auto` can't reach it from here. Edit that model's entry in `modelSettings` to change or remove its level.